One contractor on a web team cannot get a request through. Each attempt in Claude Code ends in a `400` that starts with `Unexpected value(s)` and lists `effort-2025-11-24`. He runs a current version, and his colleagues on the same LLM gateway, the company proxy to the model provider, have no trouble.

He should check his `ANTHROPIC_BETAS` environment variable. From v2.1.310, Claude Code recognizes this message when the gateway forwards it unmodified, and it resends the request once without `output_config.effort` and its `anthropic-beta` value. A developer whose `ANTHROPIC_BETAS` lists `effort-2025-11-24` keeps sending the value anyway, so an upstream that rejects it keeps answering with the `400`. The fix is on his machine: remove the `effort-2025-11-24` entry from `ANTHROPIC_BETAS`. The gateway needs no change for this case.